Safety Cases API code written for the Claude API sends Claude API credentials to `https://api.anthropic.com`. On Claude Platform on AWS and on Claude Models on Google Cloud (Anthropic managed), where the API is also in beta, both parts have to be replaced with that platform's own credentials and base URL. Access is then tested by listing Safety Cases. Getting 200 back confirms that the caller can list them, including when the returned list has no entries.